Cloud Audit Logs is the place to investigate `injection failed` (HTTP 502) for a Google Cloud identity connected through Claude Tag's federated agent access. Find the Security Token Service API entry for the token exchange. If you named a service account, also find the IAM Service Account Credentials API entry. If you use VPC Service Controls, check the Policy Denied audit log as well. A missing entry can mean that Google refused the exchange without logging it.